**Fix, retry, escalate: a refused flagged message read**

The sequence for a 400 error on a request to read a flagged message through the Safety Cases API is to correct the cause, try again, and go to your Anthropic account team if the failure persists. Knowing what to correct comes first. A refusal by your bucket is reported as `storage_bucket_unreadable`, while a refusal by your customer-managed key is reported as `cmek_key_disabled`. The field that carries the code is `error.details.error_code`.